Priya, a QA engineer, builds a prompt in Claude Code that lists six nearly identical test cases, and she retypes each line by hand. Vim editor mode, switched on in `/config` → Editor mode, lets her copy and rearrange text from NORMAL mode, which `Esc` enters.

To copy a line she presses `yy` or `Y`; vim calls copying "yanking". Smaller pieces use `yw` for a word, `ye` to the end of a word, and `yb` going back. `p` pastes after the cursor and `P` pastes before it. To nest a sub-case she indents its line with `>>`, and `<<` dedents it again. `J` joins lines that she split by accident. When an edit goes wrong, `u` undoes it. After she indents one line, moving to the next and pressing `.` repeats that last change.